Before moving a Claude Managed Agents (beta) agent from a cloud environment to a self-hosted sandbox, look at how its code authenticates to outside services. If the code holds only a placeholder and relies on Managed Agents to substitute the real key in outgoing HTTPS requests, that arrangement will not carry over. The placeholder mechanism belongs to environment variable credentials, a kind of vault credential that self-hosted sandboxes cannot use.